Anthropic Interviewer, the research survey tool available on Claude Free, Pro and Max, has a stated retention period for sessions completed in December 2025. Anthropic stores the contents of those interviews in its secured back-end for up to 5 years. The figure is an upper limit on storage, and it is stated for December 2025 sessions specifically. Interviews completed after March 23, 2026 have their data handling explained in a separate Anthropic Privacy Center article.